**Storing an Anthropic admin credential on a shared Terraform runner**

*We planned to leave a permanent org admin credential in our shared runner's environment. Only the Anthropic provider reads it, so that's contained, isn't it?*

No. The environment is readable by more than the Anthropic Terraform provider. Provisioners, external data sources and other providers in the same configuration can all read credentials from it, so don't keep a long-lived organization admin credential on a shared runner.

For automation on the Claude API, use Workload Identity Federation. A federation profile can manage organization resources when its rule grants the `org:admin` scope and targets a service account whose `organization_role` is `admin`. An admin working by hand can sign in at a terminal with `ant auth login --profile admin --scope org:admin`.